Claude Cowork can work directly with the systems a person already uses, while that person decides what permissions and access it gets. For an account health check, for example, those systems might be Salesforce, Zendesk and Google Drive. The links that make this possible are called connectors, and they are configured in Cowork by navigating to Customize → Connectors.